Before leaving on Friday, a release engineer considers starting a job that might run all weekend. He has two fears: that an interruption on Saturday will throw away a day of work, and that the assistant will lose the thread of so large a task.

Dynamic workflows in Claude Code, which spread a task across many subagents, are built for parallel, long-running work that can extend into hours and days. Progress is saved as the run goes, so an interrupted job picks up where it left off instead of starting over. For the second fear, Anthropic says that because the coordination happens outside the conversation, the plan stays on track no matter how big the task gets. He should still expect meaningfully more usage than a typical Claude Code session; Anthropic recommends starting on a scoped task first.